Someone who wants a mosque's prayer times through Claude can start from either the mosque's name or a place to search near. The same lookup also gives access to the jumu'ah times, the details of the masjid (the word for a mosque) or the donation campaign that it runs. The Claude marketplace plugin that does this is called Masjidbox. No account is needed for it, and its access is limited to reading.